How does an organization that applied to host Claude Corps fellows come to meet them and be paired with them, and when are the decisions taken? In Cohort 2, this happens through a process called selection and matching. Applicants looking for the method and timing of those decisions can watch the on-demand webinar that covers them, titled "Claude Corps Cohort 2: How to Become a Host Organization".